A community radio station keeps its playlist server's MCP tunnel in Claude Enterprise on Docker Compose. A volunteer developer has rebuilt the containers to trust the building's decrypting proxy and is searching for where to swap them in.

The place is `.env`. Two variables select the images, each written as `<repository>@<digest>`. `PROXY_IMAGE` is for `tunnel-gateway`, the image that runs the setup component and `mcp-proxy`. `TUNNEL_CLIENT_IMAGE` is for `tunnel-client`.

```
PROXY_IMAGE=registry.example.corp/tunnel-gateway@<digest>
TUNNEL_CLIENT_IMAGE=registry.example.corp/tunnel-client@<digest>
```

Use the digests of your own builds, and change the variable only for an image that you built with the forward proxy's certificate authority (CA). Sign in to your registry on every host that runs the stack. For an install whose files haven't been written yet, note each image's repository and digest and leave this edit for later.